A chat history grows from 10 blocks to 15 between two Claude Messages API calls. The second call finds no cache entry at block 15, walks back to the one that the first call left at block 10, reads it, handles just blocks 11 through 15 as new input, and stores a fresh entry at block 15. This works because old turns stay unchanged. The pattern is to put the prompt caching `cache_control` breakpoint on each request's final block, and it holds while a turn adds fewer than 20 blocks.